Turning a topic or some background notes into a well-formatted Slack announcement, and keeping it as a Slack draft, is the job of one command in the partner-built Slack plugin. The user supplies the subject or context, which the command receives as `$ARGUMENTS`. That command is named `draft-announcement`, and its definition lives in the file partner-built/slack/commands/draft-announcement.md within the anthropics/knowledge-work-plugins repository on GitHub.